**Neither Entra nor AD FS**

A shipping cooperative uses an identity provider that is neither Microsoft Entra ID nor AD FS, but it does accept the Windows sign-in. Ingrid wants dispatchers connected to the route-planning server the moment Claude Desktop opens on their PCs.

**Auto-connect** (`oauth.autoConnect`) covers such providers in Claude Desktop 20.10192.0 or later, on Windows, for a managed MCP server set to **Bring your own client**. Ingrid puts the identity provider's address in the Local intranet zone on the devices.

Her provider begins sign-in at one hostname and passes it on to a second one. When an identity provider sends the sign-in on to another host like this, that host goes in the server's **Additional redirect referrer hosts** field, where several hostnames are separated with spaces. The entry still needs **Client ID**, the authorization server details, and a **Scope** that includes `openid`.